**Decision guide: matching a trail question to an AllTrails plugin tool**

The AllTrails plugin, which appears in the Claude marketplace under the tagline "Find your next hike," brings AllTrails into Claude so that users can look for their next outdoor adventure there. It provides five tools. The marketplace listing gives only their names, so the pairings below are readings of those names and not documented behavior.

1. **The starting point is a place.** The name `find_trails_near_location` points to looking for trails close to a location.
2. **The starting point is a bounded area.** The name `find_trails_within_bounds` points to looking for trails inside set limits.
3. **The trail's name is already known.** The name `search_trails_by_name` fits this case.
4. **More information about a trail is wanted.** The name `get_trail_details` points to retrieving it.
5. **The question concerns weather.** The name `get_trail_weather_overview` points to a weather summary for a trail.

The listing says that AllTrails helps people connect with the outdoors and discover new places, covering everything from local walks to bucket-list adventures. Those two ends of the range suggest different starting points. Someone who wants a local walk has a location in mind, which matches the first case. Someone planning a bucket-list adventure may already know what the trail is called, which matches the third. Going by the names, either person's follow-up questions about the trail or its weather would match the fourth and fifth cases.